**What is Zoho CRM, exactly? I saw a connector for it in the Claude marketplace and have never used the product.**

Zoho CRM is a cloud-based sales and customer platform. As the Claude marketplace listing for its connector describes it, the platform brings sales, marketing, and customer service together. Teams keep their leads, contacts, accounts, and deals in it. The listing also names several built-in features: Blueprint is used to follow structured sales processes, workflows and Cadences automate follow-ups, and Zia supplies AI insights. The connector you found links Claude to that platform, so a Zoho CRM user can query, change, and configure the CRM in plain language.